**`evaluated_permission` on a custom tool call (Claude Managed Agents)**

`evaluated_permission` is a field on the `agent.custom_tool_use` event, which a Claude Managed Agents session emits when the agent calls a custom tool, meaning a tool that your application runs itself. Read the field first. If its value is `ask`, confirm the call before running the tool. If its value is `deny`, do not run the tool and do not send a result for that call. This check comes ahead of any custom tool result that a Go application sends through the SDK's beta sessions API.